**I defined a `ToolParam` in Go. Does the API now call my function?**

No. With `client.Messages.New` in Anthropic's Go SDK, declaring the tool is only the first of four jobs, and all four are yours in a manual loop:

1. Declare each tool as a `ToolParam`.
2. Check the response's `StopReason`.
3. Execute the requested tools in your own code.
4. Send the outputs back as `tool_result` blocks.

The first step looks like this:

```go
addTool := anthropic.ToolParam{
    Name:        "add",
    Description: anthropic.String("Add two integers"),
    InputSchema: anthropic.ToolInputSchemaParam{
        Properties: map[string]any{
            "a": map[string]any{"type": "integer"},
            "b": map[string]any{"type": "integer"},
        },
    },
}
tools := []anthropic.ToolUnionParam{{OfTool: &addTool}}
```

That loop suits approvals, custom logging or conditional execution. Otherwise the beta tool runner is recommended and handles the cycle for you. Async tools follow a separate manual pattern.